The learner workbook in the Claude Academy course AI Fluency for pK-12 Train the Trainer comes with a recommended order of use. The trainer tries the workbook personally first, on the course page where it appears. Downloading it for the people they train is the second step, done with the buttons at the bottom.